**Which command does which job**

Kwame inherited a transit-schedule server for the Model Context Protocol (MCP) when a teammate left. His handover note says to check the listing file without sending it, sign out of the old account, and release under his own login, but it names no commands.

All of those jobs belong to `mcp-publisher`, the official CLI for the MCP Registry (currently in preview). It has six commands:

| Command | Purpose |
| - | - |
| `init` | Create a `server.json` file template |
| `login` | Authenticate with the registry |
| `logout` | Clear saved authentication |
| `publish` | Publish `server.json` to the registry |
| `status` | Update the status of a server version |
| `validate` | Validate `server.json` without publishing |

Here `server.json` is the server's metadata file. Kwame runs `mcp-publisher validate` to check it, `mcp-publisher logout` to clear the saved credentials, `mcp-publisher login github` to sign in, and `mcp-publisher publish` to release. With GitHub authentication, the server name must start with `io.github.your-username/`.